**Can I hand Claude Opus 4.8 a pile of screenshots and get an edited image back? Also, how big can the request and reply be?**

Screenshots can go in, but an image won't come out. Claude Opus 4.8 (`claude-opus-4-8`) takes text and images as input and returns text only, so you would get a written description or analysis instead of an edited picture.

On size, the model's context window is 1M tokens. A reply on the synchronous Messages API can be at most 128K tokens long. That output figure is specific to synchronous calls: on the Message Batches API, Claude Opus 4.8 can produce up to 300k output tokens if you send the `output-300k-2026-03-24` beta header.